Budget cuts at a coffee roasting company mean one of its two Kubernetes clusters is going away. Staff use Claude to check green-bean inventory through a link that runs in both clusters, and the engineer worries that everyone will have to set up their connectors again.

The link is a Claude Enterprise MCP tunnel, and each cluster has its own install of the tunnel stack. Retiring one of them calls for the procedure that removes a single cluster or host. It takes out only the departing install and leaves the tunnel and its connectors in place.

There is one case that it doesn't cover. If the roaster later shuts down the second cluster too, that cluster holds the last install, and the right move then is to remove the tunnel itself instead of running the single-install steps again.